Jaz Accounting, a plugin in the Claude marketplace, is described in its listing with three defaults in a single sentence: "IFRS-first, multi-currency, multi-user by default." IFRS stands for International Financial Reporting Standards, a set of accounting standards. Multi-currency refers to working with more than one currency, and multi-user refers to use by more than one person. These three characteristics are claims made on the plugin's own marketplace page.